Haruto sets up Claude Code for a team working in an `ap-*` AWS region. Claude Code keeps preferring `apac.` model IDs on the Amazon Bedrock Invoke API, but his account has `jp.` inference profiles that he wants tried first.

The `ANTHROPIC_BEDROCK_REGION_PREFIX` environment variable chooses which cross-region inference profile prefix Claude Code tries first. It accepts `us`, `eu`, `apac`, `jp`, `au` and `global`. In Bash or Zsh:

```bash
export ANTHROPIC_BEDROCK_REGION_PREFIX=jp
```

The value remains a preference, not a guarantee. Claude Code also ignores the variable in two cases. In AWS GovCloud regions it always uses `us-gov.`, the only prefix that routes within the GovCloud partition. And if Haruto mistypes the value so that it isn't one of the six, Claude Code falls back to the prefix derived from the region.